**Q: What fixes were on the table for the MCP spec's own draft-07 schema, and which did the author want?**

SEP-1613, the Model Context Protocol (MCP) proposal created 2025-10-06 that made JSON Schema 2020-12 the default for embedded schemas, noted that the specification's own schema referenced `draft-07` because its generator, `typescript-json-schema`, supported only that version. It listed three options:

1. Update the schema generation script to patch the output to 2020-12 after generation, which the author had done in the proposal's PR.
2. Switch to a different schema generator that supports 2020-12.
3. Leave the schema as is, since it arguably didn't conflict with the specification.

The author, Ola Hungerford, preferred option 1 in the short term and option 2 as a follow-up. The proposal presented this as an open question.